**I'd like to adjust my tool's output in Ruby before the runner adds it to the chat history. Where do I intercept it?**

You can't catch it before it is added, but you can edit it right after. The beta tool runner in Anthropic's Ruby SDK, which executes the tools Claude calls, has no hook that returns tool results. When `runner.next_message` returns, the runner has already run that turn's tools and appended their results as the last element of `runner.params[:messages]`. Your window runs from that moment until the next request sends them to Claude, so change them in place there:

```ruby
message = runner.next_message
tool_results_message = runner.params[:messages].last
# edit tool_results_message[:content] here, before the next request
```

Confirm that this last entry really holds tool results before you modify it.